**How do I get a PDF contract into a Claude prompt so it can be summarized?**

The Claude Cookbook guide "Summarization with Claude" (published August 7, 2024) handles this in Python with one wrapper function, `get_llm_text(path)`, which runs three steps in order. `extract_text_from_pdf` reads the text out of each page with `pypdf`, `clean_text` tidies it, and `prepare_for_llm` truncates it to an approximate token limit.

```python
def get_llm_text(path):
    extracted_text = extract_text_from_pdf(path)
    cleaned_text = clean_text(extracted_text)
    llm_ready_text = prepare_for_llm(cleaned_text)
    return llm_ready_text

text = get_llm_text(pdf_path)
```

The returned string goes straight into the summarization prompt. If your document is already plain text, you can skip the PDF step and assign it to `text` yourself.